During long refactoring sessions, Mei wants a gauge showing how full Claude's working memory is. Her homemade gauge in the Claude Code status line, a scripted bar fed JSON on stdin, prints "null%" right after launch.

The data comes from the `context_window` object. It contains `total_input_tokens`, `total_output_tokens`, `context_window_size`, `used_percentage`, `remaining_percentage` and a nested `current_usage` object with `input_tokens`, `output_tokens`, `cache_creation_input_tokens` and `cache_read_input_tokens`.

Both percentages can be `null` early in the session. `current_usage` is `null` until the conversation has an API response, and `null` or all zeros after `/compact` until the next API call. A default value repairs her gauge:

```bash
jq -r '"\(.context_window.used_percentage // 0)%"'
```

In a local session, `used_percentage` is measured against the auto-compact window, or against `context_window_size` when auto-compact is off. Before v2.1.336, it was a percentage of `context_window_size`.